**A 400 after rebuilding the request**

An agent runs well for a dozen turns, then its code regenerates the system prompt with fresh wording, and the next call returns a 400 error. On a Claude model with preserved thinking, `claude-sonnet-5-6` for instance, thinking depends on the content that preceded it, so altering `system`, `tools`, or a past message can make the later thinking invalid. The remedy is to leave sent content untouched, place new material last in the conversation, and keep sending it afterward. The test that the rebuilt request failed is called the prefix check.